**An older project I inherited references the NuGet package `Anthropic` at a 3.X version. That means it's already on Anthropic's official C# SDK, right?**

No. Versions 3.X and below of the `Anthropic` package were used for the tryAGI community-built SDK, which is a separate library from the official Anthropic SDK for C#. The package name became the official SDK as of version 10 and later, and the community SDK moved to a new NuGet package called `tryAGI.Anthropic`. Your inherited project is therefore using the tryAGI client. If you want to stay with that client, change the package reference to `tryAGI.Anthropic`. If you want the official SDK for calling the Claude API, use `Anthropic` at version 10 or above.